**A teammate swears the Claude Code env scrub leaves `NPM_TOKEN` alone, since she tested it a while back. On my machine it's removed. Who's right?**

Probably both of you, on different versions. The subprocess environment scrub (`CLAUDE_CODE_SUBPROCESS_ENV_SCRUB=1`) was narrower before Claude Code v2.1.251. Back then it removed `ANTHROPIC_API_KEY` and `AWS_SECRET_ACCESS_KEY`, but it did not change `NPM_TOKEN`, `DB_PASSWORD`, `CLAUDE_CONFIG_DIR`, or a password-bearing `DATABASE_URL`, `PIP_INDEX_URL` or `NPM_CONFIG_REGISTRY`.

From v2.1.251 on, subprocesses lose `NPM_TOKEN`, `DB_PASSWORD`, `CLAUDE_CONFIG_DIR` and a `DATABASE_URL` containing a password. The two registry URLs are kept, with the username and password cut out when they contain a password.